After a successful update of a Claude Tag Bundle's GitHub access, the Claude API sends back the Bundle's repository lists with status 200. In the example response, `bundle_id` identifies the Bundle, `repositories` lists write access, `read_only_repositories` lists read-only access, and `"type": "bundle_repositories"` labels the object:

```json
{
  "bundle_id": "capp_011CZkZjLP1cWxj5EtMmdgbq",
  "read_only_repositories": ["acme/docs"],
  "repositories": ["acme/api", "acme-labs/*"],
  "type": "bundle_repositories"
}
```

This return value of the beta Update Bundle Repositories endpoint is a `BetaClaudeTagBundleRepositories` object.